Searching files, organizing folders and collaborating with teammates on Box content can all be done from inside Claude Code, with no need to step out of the current workflow. That is the claim made by a marketplace listing on claude.com, which describes working with Box content "directly from Claude Code". The plugin the listing describes is called Box.